**Why the working directory matters for `ant apply` in the sandbox demos**

An intern wants to try one self-hosted sandbox demo from anthropics/claude-quickstarts. His terminal is sitting in `managed-agents/self-hosted-sandboxes/`, and he wonders whether he can create the resources from there and skip changing directory.

He should never run `ant apply` from that top-level directory, for two reasons. First, the command walks down into the poller demos (`docker/`, `docker-memory/`, `archil/` and `openshell/`) and creates their resources too. Second, it leaves a `claude-lock.json` behind at that level. This file records the IDs of created resources, and every directory below would then find the top-level copy first.

The right place is the directory that declares what he wants. For a poller demo, that is the demo's own directory. For the webhook-started providers, it is `webhook-demo/`. From there he runs:

```sh
ant apply --yes .
```